**Q: I saw token budget tags for Claude Haiku 4.5 and was about to paste them into my system prompt. Is that how I turn on context awareness?**

No, leave them out. Context awareness, which lets Claude Sonnet 4.5 and Claude Haiku 4.5 track their remaining context window, is automatic and has nothing to enable. The Claude API injects the tags itself, and you never send them. In the system prompt of every request, it supplies the total window:

```xml
<budget:token_budget>200000</budget:token_budget>
```

After each tool call, it supplies an update on remaining capacity:

```xml
<system_warning>Token usage: 35000/200000; 165000 remaining</system_warning>
```

Both tags come from the API, so your request needs no changes for either model.